Priya leads a small product team that wants to put Zoom meetings inside a desktop program, and she needs to know what shapes such a program usually takes before she writes a plan. The Zoom plugin, a partner-built Claude plugin at `partner-built/zoom-plugin` in Anthropic's knowledge-work-plugins repository, has a page for this. Its Meeting SDK Electron skill, which covers embedding Zoom meetings in desktop apps built with Electron, includes `concepts/high-level-scenarios.md`.

The page describes four kinds of desktop app:

1. A desktop internal meeting client.
2. A compliance-focused recorder assistant.
3. A support operations dashboard.
4. An AI-assisted desktop meeting copilot.

Each scenario is a short list of the steps and SDK modules involved. Priya can compare her idea with the four outlines, pick the closest one, and see which parts her team would have to build.